**Q: We plan to hire a business development lead abroad before we have any entity there. Would the employment-legal international-expansion skill raise a concern?**

Yes, it calls for a PE (permanent establishment) risk flag. The skill, in Anthropic's claude-for-legal repository, has Claude raise that flag explicitly when roles include sales, business development, account management, or anyone with authority to negotiate or sign contracts on behalf of the company. The flag warns that such a role may create a taxable permanent establishment in the country even before a legal entity exists. The skill treats this as a tax question rather than an employment question, and it says tax counsel must assess it before the first hire.